Searching for `identity_token_provider` turns up nothing useful for a Rust developer adding Claude to a drone-inspection report tool on an Azure VM Scale Set. She took the name from a colleague's Python script, which hands a Microsoft Entra managed identity token to the client.

The option she wants belongs to Workload Identity Federation, where an Entra token is exchanged for an Anthropic access token. Each Anthropic SDK names it differently:

| SDK | Option |
| --- | --- |
| Rust | `.identity_token()` |
| Java | `IdentityTokenConfig` |
| TypeScript | `identityTokenProvider` |
| Go | `option.WithFederationTokenProvider()` |
| PHP | `identityProvider` |
| C# | `IdentityTokenProvider` |
| Python | `identity_token_provider` |

For her Claude API client in Rust, the answer is `.identity_token()`. Supplying the option lets the SDK handle the exchange at `POST /v1/oauth/token` and the refresh loop. Where the option takes a token provider, the SDK calls that provider again for each refresh.